The Common Room roi-attribution skill normalizes domains in path A, its action-first match between rep actions and CRM accounts. Each domain is lowercased and stripped of any scheme, `www.` prefix or path, so `acme.com/legal` becomes `acme.com`. Free-mail domains are dropped. Matching uses the company `domain` on the action row. Only when `domain` is null does Claude fall back to the domain of `contactEmail`, and it labels those matches weak, because a job changer's email is often still the previous employer's.